A site reliability engineer built an incident assistant on the Claude API. Whenever it pulls a log dump to count errors, the whole dump sits in the main conversation for every later turn.

A subagent solves this. On the Claude API, a subagent is simply a nested messages loop with its own context. It runs its own tool calls, absorbs its own bulky tool results, and hands back a single line to the orchestrator, the parent loop that manages the overall job.

He moves the log lookup into such a loop, gives it the log tool, and asks for a one-line answer. The orchestrator receives that line, and the dump never enters its context. The approach suits self-contained subtasks where only the result is needed. Because the subagent shares no cache with its parent, it wins when its tool results are large relative to the parent's cached prompt.